`client.beta.sessions.threads.events.stream` is the Python and TypeScript SDK method that streams a single session thread (one subagent's event stream in a multiagent session) in Claude Managed Agents (beta). Although the method name contains `events`, the REST path behind it does not. The thread path ends in `/threads/{thread_id}/stream`, whereas the session-level stream ends in `/events/stream`:

```
# one thread
GET /v1/sessions/{session_id}/threads/{thread_id}/stream
# session level
GET /v1/sessions/{session_id}/events/stream
```